**Does cURL's `-d` flag take care of the content type when I post JSON to the Claude Messages API, or should I set it myself?**

Set it yourself. The Claude API lists `Content-Type` as a required header for raw HTTP requests, and the value it takes is `application/json`. Add it with an explicit `-H` option next to the authentication and version headers:

```bash
curl https://api.anthropic.com/v1/messages \
  -H "Content-Type: application/json" \
  -H "x-api-key: $ANTHROPIC_API_KEY" \
  -H "anthropic-version: 2026-10-21" \
  -d '{
    "model": "claude-opus-5-6",
    "max_tokens": 64000,
    "stream": true,
    "messages": [{"role": "user", "content": "Write a limerick"}]
  }'
```

This example turns on streaming, where the reply arrives as Server-Sent Events. The request body is still JSON, so the request still sends `Content-Type: application/json`, the same as a non-streaming Claude API call.